"If nothing could disprove it, it's not a thesis" is a test of falsifiability for investment ideas: a thesis has to be open to being proven wrong. A related principle says that disconfirming evidence deserves the same rigor in tracking as confirming evidence. Both appear among the important notes of thesis-tracker, the equity-research skill in Anthropic's anthropics/financial-services repository on GitHub.